# Help desk questions on files, Projects and plugins in Claude Desktop

These answers cover versions 1.44121.1 and 1.44121.4 of Claude Desktop, both released on 2026-09-02.

**Can I send a spreadsheet to Claude from my computer's "Open with" menu?**
Yes, since v1.44121.1, which put Claude in that menu for common work files. Spreadsheets, PDFs, Word and PowerPoint documents, text files and images are among them. The feature covers macOS and Windows. On Windows it applies to Microsoft Store and MSIX installs, so check how the app was installed if Claude is missing from the menu.

**Can I look at a PowerPoint file inside a Code session?**
The Files pane in Code gained inline previews in v1.44121.1 for PDF, Word, Excel and PowerPoint files. That version also changed the pane to show files as tabs beside a collapsible file tree, with preview tabs on a single click, multi-select and richer right-click menus.

**After an import I have two Projects with the same name. How do I combine them?**
In third-party (3P) deployments, v1.44121.1 added a Duplicates step to the import wizard for this situation. It can merge the imported sessions into your own Project and remove the duplicate. The same merge is available on the Projects page.

**I only have Chat. Can I use skills from my organization's plugins?**
In 3P deployments, v1.44121.4 added Chat support for skills from organization-provided plugins. It also let Chat-only users see and manage those plugins under Customize, in the same way as in Cowork.